**Wider rollout without universal project creation**

An organization may want more code-owning teams using its vulnerability scanner while keeping project creation restricted. Admin control over who views projects, triages findings and creates projects makes that arrangement possible. Anthropic added these role-based access controls to Claude Security on October 21, 2026. Turning the product on is also an admin task, done in the admin console, and admins choose which team members have access.